`outbound_calling/exception_rules` handles exception rules at each Zoom Phone outbound calling level: account, site, user and common area. GET lists the rules and POST adds one. Appending `{exceptionRuleId}` targets one rule, which PATCH updates and DELETE deletes. The Zoom plugin's endpoint inventory in Anthropic's knowledge-work-plugins repository lists no GET for a single exception rule by ID. The user level shows the full set:

```
GET    /phone/users/{userId}/outbound_calling/exception_rules
POST   /phone/users/{userId}/outbound_calling/exception_rules
PATCH  /phone/users/{userId}/outbound_calling/exception_rules/{exceptionRuleId}
DELETE /phone/users/{userId}/outbound_calling/exception_rules/{exceptionRuleId}
```